A chief information security officer at an airline is about to let automated agents respond to attacks, and a colleague argues that since these agents are on the defenders' side, they need less scrutiny.

Anthropic's Zero Trust for AI agents guide disagrees. Agentic SOAR, the adaptive generation of Security Orchestration, Automation, and Response platforms, is powerful, and its blast radius can be significant. The guide says organizations should not blindly trust defensive automation any more than other autonomous systems, and it applies three Zero Trust principles: verified integrity, limited blast radius and clear escalation paths.

Monitoring and audit apply as well. Defensive agent actions should be logged, traced and reviewed like any other agent activity, which the guide says ensures accountability and allows defensive capabilities to improve over time.